Network limits alone leave a gap for an agent that can run commands. Once a Claude Managed Agents (beta) environment allows a host, any operation can be sent there, including publishing a package or otherwise uploading data. A short `allowed_hosts` list narrows the destinations but not what happens at them. If the agent retains the `bash` tool, cover that gap by also setting the tool's permission policy.